**Q: I've written the new token to `data/connect-token` for our Claude Enterprise MCP tunnel on Docker Compose. Do I restart the tunnel container now?**

Start a second tunnel client alongside the first. The new one reads the new connect token at startup, and the old one stays in place for now. From the deployment directory, run:

```bash
OLD=$(docker compose ps -aq tunnel-client)
docker compose up -d --no-deps --no-recreate --scale tunnel-client=2 tunnel-client
NEW=$(docker compose ps -aq tunnel-client | grep -v "$OLD")
```

The first line saves the existing container in `OLD`, the second scales `tunnel-client` to 2 without recreating it, and the third saves the added container in `NEW`. Keep this shell open, since the step that stops the old client uses both variables. The tunnel must be below its tunnel client limit.